**Offboarding a contractor who marked security controls**

A greenhouse-automation company is closing out a contractor's access, and his account is due for deletion. He marked six security controls in claude.ai, and the lead developer is about to redo them all out of fear that they will disappear with him.

Deleting the account does not remove his work. Each entry is a Security posture attestation, recording how the organization stands on a control. When the attesting person's account is deleted, Anthropic keeps the fields, such as the value and dates, but without that person's account. The comment, his written answer, is kept too.

So the statuses and explanations stay stored, while the account drops out of the fields. The Activity Feed can hold a separate record of who attested, and deleting the account does not delete that record.